A biotech analyst wants odds on whether a registered phase 3 trial will hit its goal, and she dreads writing a long setup file describing the drug, the disease and the model before any work can start. In the Clinical Trial Forecast skill, part of Anthropic's anthropics/life-sciences GitHub repository, she doesn't write that file. A prompt called forecast_scope.md has Claude set up the forecast of probability of technical success for one registered clinical trial by writing project.json. This step replaces the project configuration a person would otherwise write by hand. Everything later steps need to know about the trial, the indication, the report and the model comes from project.json. The analyst supplies the trial's NCT id, her question and a folder of source files, and the skill runs in Claude Science.